**Local MCP servers that run outside a launcher's sandbox**

The local MCP servers that users add are among the tools that Claude Desktop on 3P runs on its own, so the sandbox that an organization's corporate launcher applies to Claude Code on macOS doesn't contain them. An administrator can shut them off, at the price of also stopping local servers that run inside that sandbox. The key for this is `isLocalDevMcpEnabled`, with the value `false`.